A freight dispatcher's agent asks for a truck's current location. Tomás, the backend developer, already has the answer from his own database and wonders how to hand it back so the agent can carry on.

In Claude Managed Agents, the answer to a custom tool (a tool that the application executes) is posted as a `user.custom_tool_result` event. Its `custom_tool_use_id` must be the `id` of the `agent.custom_tool_use` event being answered. The result travels as a text content block, so Tomás serializes his dict with `json.dumps`. The session resumes after the result is posted. With the Python SDK:

```python
import json

def send_result(custom_tool_use_id, result):
    client.beta.sessions.events.send(
        session_id=session.id,
        events=[
            {
                "type": "user.custom_tool_result",
                "custom_tool_use_id": custom_tool_use_id,
                "content": [{"type": "text", "text": json.dumps(result)}],
            }
        ],
    )
```

For an `agent.custom_tool_use` event named `ev`, he calls `send_result(ev.id, result)`.